An intern receives a new laptop and is told to get her coding agent talking to the company's Microsoft data platform by lunch. She expects to install a command-line tool, sort out sign-in, and edit server settings by hand, and she does not know the order.

The Microsoft Dataverse plugin reduces this to two actions. First she installs the plugin. Then she gives her agent this prompt:

```
Connect to Dataverse
```

The prompt starts a one-time setup that does three things: it installs the Dataverse CLI, manages authentication, and registers the MCP server. Since the setup is one-time, it is a step for the beginning only. Once connected, she describes her goals in plain English and the agent handles the rest, according to the plugin's listing in the Claude plugin marketplace.